**Do I enable a beta on each request in a batch?**

*Each request in my Claude Message Batch has its own `Request.Params` with model and max tokens, so I figured the beta flag goes there too. Using Java.*

It goes one level up. In the Claude Java SDK, `.addBeta(...)` belongs on the outer `BatchCreateParams` builder, and not on the per-request `Request.Params` builder. Submit the batch through `client.beta().messages().batches()` with the beta package's params class:

```java
import com.anthropic.models.beta.messages.batches.BatchCreateParams;

var batch = client.beta().messages().batches().create(BatchCreateParams.builder()
    .addBeta(betaName)
    .addRequest(BatchCreateParams.Request.builder()
        .customId("request-1")
        .params(BatchCreateParams.Request.Params.builder()
            .model(model)
            .maxTokens(16000L)
            .addUserMessage("Summarize climate change impacts")
            .build())
        .build())
    .build());
```

In this snippet `betaName` is the beta's name string and `model` is a model ID that supports it. Settings such as `.model()` and `.maxTokens()` remain on `Request.Params`.